A `400` with no error code from the Claude Tag API (beta, Claude Enterprise only) means that the input is invalid, or that the operation doesn't apply to this channel, workspace, Bundle, or organization. Correct what the message names. Examples of invalid input in a Claude Tag Bundle request include:

* A repository entry in none of the accepted forms
* An unknown field in a plugins request
* An added plugin entry that isn't a plugin ID